An accessibility lead, Carmen, is writing a tip sheet for four colleagues who use Claude Code with screen readers. They all ask how to hop back a few exchanges without listening to everything in between, and each uses a different terminal.

Claude Code emits OSC 133 shell-integration markers at turn boundaries. These markers let a terminal's jump-to-previous-prompt key move from turn to turn. Carmen's sheet for screen reader mode lists the keys:

- iTerm2: Cmd+Shift+Up.
- VS Code terminal: Ctrl+Up on Windows, Cmd+Up on macOS.
- Windows Terminal: no key by default, so bind the `scrollToMark` action in its settings.
- Kitty and Ghostty: look up the jump-to-prompt key in the terminal's own documentation.

She adds a caution that macOS Terminal doesn't act on the markers and that Claude Code doesn't emit them in WezTerm. Users there search the scrollback for `you:` instead.